A higher effort level in the Claude API does not promise more thinking on each individual run. Effort sets how many tokens Claude spends on a response, yet runs vary. In Anthropic's three-run sweep on Claude Opus 5.5, `high` ranged over 19–116 thinking tokens and `medium` over 77–97, so one `high` run thought less than any `medium` run. Developers comparing levels should use many prompts and compare averages.